A finishing time of 63 minutes against 93, at half the cost, was the result Anthropic reported from an internal financial-analysis test. The task was to judge whether a proposed merger of two fictional HR software companies made sense at its price, first through an Excel financial model and then through an executive presentation. Claude Opus 5 took the longer time. The faster, cheaper run came from Claude Opus 5.5, whose model Anthropic found more thorough and whose presentation it found easier to read.